Chris Rohlfs, Staff Data Scientist for AI Trust, Safety, and Quality at the K-12 AI platform MagicSchool, named one of the challenges of moderating AI in schools: K-12 students naturally explore and push boundaries. For that reason, he said, the AI that MagicSchool provides to the classroom needs to be robust and to adhere to strict guidelines the company sets for safety, fairness, and educational value.